Writing, editing, and browsing manual QA cases and suites in TestDino is one workflow, and handling manual execution runs is another. The TestDino plugin in the GitHub repository anthropics/claude-plugins-community keeps the two apart. Execution runs should go through the manual-run tools, while requests to create, update, or browse the cases and suites are the job of the skill named testdino-manual-tests.